With budget for only a few pieces of packaged know-how, a regional theater company's developer must choose which staff tasks Claude should be taught first. Suggestions range from casual brainstorming to weekly box-office reconciliation.

Agent Skills, directories of instructions and resources that Claude uses for a workflow, begin with a planning stage that answers this question. Good candidates are workflows that are repetitive, error-prone, or dependent on specialized knowledge. At the theater, the weekly reconciliation is repetitive, rehearsal call sheets are error-prone, and lighting cue documentation needs specialized knowledge. Planning then maps each workflow to an organizational role, such as box-office staff, stage managers or the technical crew, and determines which ones become Skills. Casual brainstorming shows none of the three traits, so it drops down the list.